**What would my auth library have to get right before I trust it to attach a Sign in with Claude login to an existing account by email?**

Every rule of the account-linking step (Step 5). A loose match can let your user into another person's account. For the address comparison, check each account that the lookup returns against the ID token's `email` claim. Lowercase only the letters A to Z in both addresses, avoiding built-in case functions, which might alter other letters. Then require the whole addresses to be identical, with dots and any `+` suffix kept. When they differ, leave that account unchanged. If the library can't follow all the rules, don't let it link by email, and don't upsert on the address. Sign in with Claude is in beta.